Fatima runs her company's plugin catalog for Claude Code. To add one extra command to a colleague's plugin, she listed it in the catalog entry, and now the plugin won't load for anyone:

```text
Plugin <name> has conflicting manifests: both plugin.json and marketplace entry specify components.
```

The catalog is a marketplace, and each plugin has an entry in it. This failure occurs when three things are true together: the plugin has its own `plugin.json`, its marketplace entry sets `strict: false`, and the entry also declares any of `commands`, `agents`, `skills`, `hooks`, `outputStyles`, or `themes`.

Two fixes exist. Fatima can remove those fields from the marketplace entry. Or she can set `strict: true` in the entry, so that Claude Code appends the entry's fields to `plugin.json`. The second choice keeps her extra command.